**Q: I'm writing one parser for the Google Drive integration and group events in Claude's compliance feed. Which fields do they all share, and which can I count on?**

Across the Google Drive integration activities and the group activities returned by the Claude Compliance API's `GET /v1/compliance/activities`, the shared required field is `actor`. It takes one of several shapes, including `APIActor`, `UserActor` and `UnauthenticatedUserActor`, so handle more than one. The `type` field is optional and defaults to the activity's name, for example `group_member_added` or `claude_gdrive_integration_updated`. `id` and `created_at` are optional strings. `organization_id` and `organization_uuid` are optional and may also be null. Everything else, such as `group_id` or `integration_id`, depends on the activity type; `group_list_viewed`, for instance, has no `group_id`.